To save time before harvest season, the lead developer of a winery's tasting-notes writer proposes skipping tests for any Claude library update that changes only the middle number. Those updates, he argues, can never break existing code.

For the Anthropic Python SDK, "never" is too strong. The package generally follows SemVer (semantic versioning) conventions, but certain backward-incompatible changes may be released as minor versions, the updates he wants to wave through. Three categories qualify:

1. Changes affecting only static types, with runtime behavior unbroken.
2. Changes to library internals that are technically public but not intended or documented for external use.
3. Changes not expected to impact the vast majority of users in practice.

A minor release of `anthropic` is therefore not guaranteed to be fully backward compatible, and the winery's team has reason to run its tests on those updates too.